During a trial at a veterinary clinic network, a developer removes a role from an agent's Keycloak user and expects Keycloak to refuse the request. The agent, running in self-hosted Claude Managed Agents, is issued a token anyway.

That outcome is expected when Keycloak accepts workload authorization grants. An agent that lacks a role still gets a token, and only the MCP server's audience and scope checks stop it. The owner of the clinic's appointment MCP server therefore has to set up those checks as part of the realm setup.

The role removal test confirms they are in place. For each role, remove only that role from a test agent's user and have the agent call a tool that needs it. The session's deployment log must contain `did not accept`.